Daniel, a sell-side analyst, has been assigned a logistics company that his firm has never written about. He needs a full report, a model, and slides for the investment committee. The initiating coverage research Skill in Claude for Financial Services supports this first-time research, including business model analysis, competitive positioning, and financial performance review.

It produces an initiation report with an investment recommendation and price target, a detailed financial model with projections and valuation analysis, and an executive summary presentation for investment committee review. The suggested data sources are web search on key company developments, SEC filings from EDGAR, public company fundamentals from FactSet, CapIQ, or Daloopa, and earnings transcripts from Aiera. Daniel can follow it with the DCF Skill for valuation. The Skill is in research preview, and access goes to Claude for Financial Services users through a waitlist.